`cargo new weather` creates the project for the Rust weather server in the Model Context Protocol (MCP) "Build an MCP server" tutorial, and `cd weather` moves into it. The commands are identical on macOS, Linux and Windows.

```bash
# Create a new Rust project
cargo new weather
cd weather
```

Inside the project, `Cargo.toml` holds the dependencies, including the `rmcp` SDK crate, and `src/main.rs` holds the server code.